A newly hired developer takes over a language-learning flashcard generator and asks where the workspace's stored data goes. Nobody on the team remembers connecting a bucket, and the Claude Console shows the workspace on a card labeled **Anthropic managed**.

That card answers the question. **Anthropic managed** is the card in the Claude Console for workspaces that use Anthropic-managed storage, which is storage that Anthropic runs. It is the default for the Claude models that require 30-day data retention, so a workspace using those models can be on it without anyone having picked it.

This also tells the developer what the workspace is not. A Claude Platform workspace on Anthropic-managed storage isn't on Enterprise Frontier Safeguards (EFS), the beta offering that writes data to storage the customer owns, because Anthropic stores encrypted copies of that workspace's prompts and responses.